Timeouts on an open stream surface as runtime-specific errors in some environments, so the TypeScript reference custom tool loop for Claude Managed Agents (beta) reconnects after every failure of a stream it is reading. Failures while connecting get stricter handling: API errors with 408, 409, 429, a 5xx status or a missing status are retried, and everything else is thrown. Attempts are spaced 1 second apart with `sleep(1000)`. Each stream is shut in a `finally` block through its `controller`:

```typescript
stream?.controller.abort();
```